Something odd shows up in the build logs of an open-source database project. Its release job reinstalls Anthropic's command-line tool on every run to have Claude draft changelog entries, the install always succeeds, and still the tool never moves past version 1.

The job installs the `ant` CLI with `go install` and the old path. Go requires a module at major version 2 or later to end its path in that version, so the CLI's module path is now `github.com/anthropics/anthropic-cli/v2`. The old path keeps installing the latest v1 release and prints no error or warning, which is why the logs look clean.

```bash
# Before
go install 'github.com/anthropics/anthropic-cli/cmd/ant@latest'

# After
go install 'github.com/anthropics/anthropic-cli/v2/cmd/ant@latest'
```

Adding `/v2` matters because version 2.0.0 of `ant` is the first to use Claude API version `2026-10-21`.